**Troubleshooting: unknown class and member names in the Anthropic Java SDK**

*Symptom: you do not know what a class or builder method is called.* Two command-line tools are fast enough for finding names. List the contents of the core jar and filter by a search term to find a class, or point `javap` at a class to see its members:

```
jar tf <anthropic-java-core jar> | grep -i <term>
javap -classpath <jar> com.anthropic.models....
```

*Symptom: you are stuck waiting on a helper program that lists members by reflection.* Compiling and running a separate reflection program is the wrong tool here. The first build is slow, in many environments slow enough to be sent to the background, which leaves you polling for it to finish. Drop the helper, write the real code with the names that `jar tf` or `javap` turned up, and compile that. A wrong member shows up as `cannot find symbol`, and the error points at the spot to fix.

*Symptom: there is no `Model.*` constant for the Claude model you want.* The typed constants trail model launches, so a missing one does not need more searching. Pass the id as a string to the `MessageCreateParams` builder, whose `.model(String)` overload handles any model id:

```java
MessageCreateParams params = MessageCreateParams.builder()
    .model("claude-opus-5-6")
    .maxTokens(16000L)
    .addUserMessage("What is the capital of France?")
    .build();
```

*Symptom: `GoogleCredentials` does not resolve during cloud platform setup.* Check the import. The class is found in the package `com.google.auth.oauth2`.